**`/commit-push-pr` fails to create a pull request**

`/commit-push-pr`, part of Anthropic's Commit Commands Plugin, commits changes, pushes the branch to origin and opens a pull request with `gh pr create`, a command of the GitHub CLI (`gh`). When `gh pr create` fails, the plugin's README lists three fixes: install the GitHub CLI, authenticate it, and ensure that the repository has a GitHub remote. The first two steps look like this:

```bash
brew install gh   # macOS
gh auth login
```

The README also links to https://cli.github.com/ for GitHub CLI installation.